The reference list on Claude Academy's "Set up and govern Claude Code" page includes four guides on technical setup topics for organizations deploying Claude Code. They are titled Development containers, Authentication, Enterprise network configuration, and LLM gateway configuration. Each subject has its own separate guide.